A well-specified task for a coding agent, or for any agent chaining several tool calls, is a case for running Claude Sonnet 5.5 at `medium` effort, with `high` held for harder or longer jobs. Where users are waiting on a response, as in chat, `medium` or `low` is the place to begin, since more effort delays the start of the reply; raise the level when quality falls short. Workloads outside those two groups begin at `high`, which is also the default effort on the Claude API.